A Stripe restricted key is the credential to create for the Claude Tag Stripe connector. Its resource permissions should be read-only. The Stripe account's full secret key should not be used for this connector. Stripe's own guide for creating the credential is at `https://docs.stripe.com/keys`, and the finished key goes into the connector's connect form in Claude Tag.